Market-implied odds can serve as one signal next to other research. A Claude user might also compare implied probabilities from one venue to another, follow how pricing on a market moved, measure trends in open interest and volume, or check which markets exist on a topic. These five tasks are the typical uses given in the listing for Lukka Prediction Markets Data MCP.